**Team standard: output limits for requests that use threshold compaction**

*Scope.* This standard covers every service of ours, in any language, that sends the `compact_20260112` edit to the Claude Messages API. That edit enables threshold compaction (beta), in which the API summarizes older context when input tokens reach a threshold.

*Rule 1: treat the output limit as the summary's limit.* The request's token cap applies to the summary too. A cap that is too small can leave the summary truncated or absent, and the API raises no error, so error monitoring will not catch it. Reviewers should look for the right name in each SDK:

| SDK language | Parameter |
| --- | --- |
| Python | `max_tokens` |
| Java, PHP | `maxTokens` |
| C#, Go | `MaxTokens` |

*Rule 2: use at least 16,000 on Claude Opus 5.6.* Summaries from `claude-opus-5-6` run long and need the room.

*Rule 3: raise the limit for the top effort levels.* A Claude Opus 5.6 request at `xhigh` or `max` effort sets 64,000 or more and streams the response.

*Rule 4: confirm the model is supported.* Our services use Opus and Sonnet. Threshold compaction supports `claude-opus-4-6`, `claude-opus-4-7`, `claude-opus-4-8`, `claude-opus-5`, `claude-opus-5-5` and `claude-opus-5-6`, along with `claude-sonnet-4-6`, `claude-sonnet-5`, `claude-sonnet-5-5` and `claude-sonnet-5-6`. The figures in Rules 2 and 3 are specific to Claude Opus 5.6, while the cap described in Rule 1 holds for every model in this list.